Kwame is a QA engineer with a few minutes before a demo of his company's browser-based video support desk. He cannot run the full test suite and wants the smallest set of checks that exercises the app's Zoom Video SDK Web integration.

Three quick probes appear in the Video SDK Web preflight runbook of the Zoom plugin for Claude:

- Token issuance and the join flow succeed once end-to-end.
- Audio/video publish-subscribe operations complete with the expected callbacks.
- Leave/rejoin works without leaked listener or stream state.

Kwame can run them in that order: get a token and join, confirm that publishing and subscribing to audio and video fire the callbacks he expects, then leave and rejoin while watching for leftover listeners or streams. The runbook is meant for use before deep debugging.